Before opening a new engagement in Claude, a senior associate wants to gather everything she will be asked so that setup takes one sitting. In the employment-legal plugin of Anthropic's claude-for-legal repository, `/employment-legal:matter-workspace new <slug>` runs an intake interview with seven items:

1. Client: the party represented, or the internal business unit if in-house.
2. Counterparty: the other side, which may be multiple parties.
3. Matter type.
4. Confidentiality level.
5. Key facts: 2–5 sentences on what the matter is about, who the stakeholders are and what is at stake.
6. Matter-specific overrides to the practice playbook, such as "client requires 24-month LoL cap not 12".
7. Related matters, given as slugs, the short hyphenated names that identify matters.

After the interview, Claude is to write `matters/<slug>/matter.md` from the skill's template.